**From 4096 to 16000 tokens: reworking a Claude Sonnet 5.5 request**

An output limit sized for a request without up-front thinking leaves less room once Claude Opus 5.6 starts thinking, so raise it, for example to `"max_tokens": 16000`. If light thinking is the aim, add `"output_config": {"effort": "low"}`. Set the model to `claude-opus-5-6`, then either drop the `thinking` field or use the type `"adaptive"`. These changes apply to any Messages API request shaped like the one below, whose `between_tools` thinking type gets a 400 error from Claude Opus 5.6:

```json
{
  "model": "claude-sonnet-5-5",
  "max_tokens": 4096,
  "thinking": { "type": "between_tools" },
  "messages": [{ "role": "user", "content": "..." }]
}
```